Claude 3.5 Sonnet, acting as judge in the recorded end-to-end evaluation of the Claude Cookbook's July 2024 guide to retrieval augmented generation (RAG), graded substance over phrasing. It compared each answer from the RAG pipeline with a reference called the Correct Answer. Different wording did not cost an answer its pass, and neither did added detail. Two conditions still applied: the answer could not contradict the Correct Answer, and it could not omit critical information that the Correct Answer contained.